**Anything read-only mode blocks in the UI can be done through the Claude Tag API instead, right? I need to attach a Bundle to a group DM.**

Not always, and your case is one of the gaps. Some changes that read-only mode refuses in claude.ai and Slack aren't available through the Claude Tag API at all, whether the mode is on or off. Examples include:

- Attaching a Bundle to a group direct message
- Disconnecting a Slack workspace or Enterprise Grid
- Making a refused setting change on the Slack defaults (Claude Tag's **Slack** page in claude.ai)

To make one of these changes, an organization owner must turn read-only mode off first. The Claude Tag API is in beta and restricted to Claude Enterprise organizations.